How wide should the columns be? A developer storing job history for a bike-share maintenance planner needs sizes for each job's title and summary, and has noticed that some titles stop mid-word.

The jobs are workflow runs in Claude Managed Agents. With dynamic workflows (beta), an agent writes a program that runs many agents; a run is one execution of it, and phases are its stages. The server shortens the `name` of a run or a phase to 64 characters and its `description` to 256 characters. In the C# and Go SDKs the fields are `Name` and `Description`.

The clipped titles therefore come from the server, and her storage code isn't at fault. Columns of 64 and 256 characters hold these values for runs and phases alike. She also asks the agent to keep names short and lead with the station district.